An auction house catalogs estate lots with a Claude 4.6 model on Amazon Bedrock. Its engineering plan lists two tasks with no order: adopt Claude API version `2026-10-21`, and try a newer model.

On Bedrock the order is fixed. Version `2026-10-21` is available there only for Claude 4.7 and later models, so the model switch comes first and the API version change second.

Until the switch happens, Bedrock calls to any model numbered 4.6 or lower keep the API version they use now. How to hold it depends on the caller. Code built on an Anthropic SDK stays on the SDK version installed today, because the SDK's major version determines the API version it sends. Code that sets the API version directly continues sending its present value. After the cataloger runs on a Claude 4.7 or later model, those calls can move to `2026-10-21`.